The default `thinking` block on Claude Sonnet 5.6 consists of a signature with no text. Two kinds of content stay hidden as a result. One is the model's reasoning. The other is its progress updates, meaning the notes that it writes between tool calls. Messages API code that wants either kind has to set `display` in the thinking configuration, since the default returns neither inside the block.